# Design note: when a configuration change reaches users of Claude Desktop on 3P

Planning a rollout for Claude Desktop on third-party (3P) starts from one rule: configuration on a device is applied at launch. An administrator testing a change should quit the app fully and open it again.

Users who keep the app running are covered by a periodic re-check, which two keys control:

| Key | Purpose | Default |
| - | - | - |
| `configRecheckIntervalMinutes` | How often a running app looks for changed configuration | 10 minutes |
| `relaunchEnforcementHours` | How long until the restart becomes mandatory | 24 hours |

When the re-check finds a change, the app prompts the user to restart and then requires the restart once the enforcement window has passed. This holds for most settings, not all. Re-checking a managed configuration (an MDM profile, a registry policy, or the Linux managed file) needs Claude Desktop 1.46388.1 or later. A changed bootstrap response, meaning configuration fetched from the bootstrap server that the device points to, follows the same re-check and restart window.

With the defaults, a running app notices a change at its next 10-minute re-check, while the user can put off the restart until the 24-hour window ends. A change that must apply sooner calls for asking users to quit and reopen.

Linux adds a case where the relaunch is part of recovery. If `/etc/claude-desktop/managed-settings.json` fails the app's ownership and permission checks, the app discards all of its settings, continues to regard the device as managed, and disables local settings too. Repairing the file is only half of the fix, since local settings remain disabled until the app is also relaunched.